Take an agent in Claude Managed Agents (beta) that runs on `claude-sonnet-5` and asks `claude-opus-5-6` for guidance before major design decisions. The tokens for that guidance are charged at the `claude-opus-5-6` rates, and they count against a session budget at that model's list price. A developer tracking spend finds them in the session's usage totals and also in the usage of the thread that produced the advice. These requests for guidance are advisor consultations, and the thread is the advisor thread. The pricing always follows whichever model is configured as the advisor, a feature that Amazon Bedrock lacks.